"I need to send out my 1099s — can you pull together a list of who needs one?" That request comes from Marcus, a fictional digital marketing agency owner, and concerns contractor payments made in tax year 2024. Claude's handling of it is illustrated with sample vendors and amounts in a worked example that ships with Anthropic's Small Business plugin. The file is `year-end-1099.md`, a reference example for the tax-season-organizer skill in the anthropics/knowledge-work-plugins repository on GitHub.